`workspace_id` and `rate_limit_id` identify an entry from the workspace endpoint of the Claude Rate Limits API, taking the place of the `id` that organization entries have. The entry's `type` is `workspace_rate_limit`, whereas an organization entry's is `rate_limit`. In Anthropic's examples, `rate_limit_id` equals the `id` of the matching organization entry, and the two entries have an identical `group` object and `models` list.

```json
"workspace_id": "wrkspc_01JwQvzr7rXLA5AGx3HKfFUJ",
"rate_limit_id": "rlt_016qriyigbdebqkzhMujdHkX",
"type": "workspace_rate_limit"
```